# What a successful delete means in the Compliance API

The Compliance API gives Claude Enterprise organizations delete endpoints for claude.ai chats, files, project documents and whole projects. Success on one of these calls raises three separate questions.

**Can it be reversed?** No. A delete that succeeds is permanent, and no recovery window follows it. Once Delete chat has gone through, the chat can't be restored and drops out of list responses. Its messages are deleted too, together with any files attached to those messages.

**How does the caller know it worked?** The response is a small confirmation envelope with two fields, `id` and `type`. The `type` field is a discriminator, a value that says what kind of result the response describes, and a caller should read it before treating the delete as confirmed. Delete chat answers with `claude_chat_deleted`. That string belongs to the chat endpoint alone. Each of the other delete endpoints gives its exact `type` value in its own response schema in the API reference.

**Is everything related now gone?** Not always. Permanence describes what was removed, and some related content can outlast the call. Chats in the unified Claude experience show this clearly. Such a chat can continue in a session in the cloud, and Delete chat deletes the cloud sessions that were started for the chat. If one of those sessions started further sessions of its own, Delete chat leaves those further sessions in place. Code artifacts that Claude created in the chat also survive and are removed with Delete code artifact.

A program that logs its deletes should therefore record a confirmed `claude_chat_deleted` as "this chat was deleted", which is a narrower statement than "all content connected to this chat was deleted".